An engineer at a news publisher wants to match each record of an Anthropic staff view to its entry in the signed log. She tried numbering the records herself, starting from one, and isn't confident the numbers line up.

Access Transparency supplies the position directly. An `anthropic_access` activity on the Compliance API Activity Feed can carry `transparency_log_leaf_index`, an integer giving the event's position in the organization's transparency log (beta). That log is an append-only, signed record that can be verified independently of Anthropic's serving systems, and an event's entry in it is called a leaf.

```json
{
  "type": "anthropic_access",
  "transparency_log_leaf_index": 41
}
```

The index is zero-based, so the value 41 in this excerpt marks the 42nd position. The field is present whenever the event has a leaf and absent otherwise, so her code should check that it exists before using it.